**Q: If we build a commerce agent Anthropic's way and a better model ships later, how much do we have to rebuild?**

Very little, according to Ali Shazal and Matthew Koen, authors of Anthropic's "A guide to the anatomy of effective commerce agents" (September 2, 2026). They say their architecture adopts a better model as a config change with an eval sweep, and everything else keeps working. Their reasoning is that most of what they describe is not about the model. The tools call systems a business already runs, the skills encode procedures it already follows, the evals are the product requirements doc written as tests, and the harness (the code around the model) enforces policy that would apply to any client.